**I assume Fountain picked Claude purely on technical performance. Correct?**

No. Anthropic's case study on Fountain, the frontline workforce management platform, calls alignment on responsible AI deployment equally important in the choice. Salim Jernite, Fountain's Chief Product Officer, explained it this way: "Anthropic's values around alignment and trust also closely match our own—to provide human-centered AI, with built-in safeguards to protect against discriminatory hiring practices and ensure compliance." Technical qualities mattered to Fountain as well, but the match in values that Jernite describes carried the same weight.